**FAQ: after a Managed Agents client comes back online**

These answers apply to clients of Claude Managed Agents sessions (beta API, `client.beta.sessions.events`).

**Will the stream catch me up on what I missed?**
No. The SSE stream at `GET /v1/sessions/{id}/events/stream` starts from the moment of connection. After a drop, such as a read timeout or a flaky network, the events from the gap are gone as far as the stream is concerned. Read them from the history list, `GET /v1/sessions/{id}/events`, after opening the new stream, and dedupe the two by event ID.

**Some history events have no `processed_at`. What are they?**
Those events are still queued. Pass over them, and keep their IDs out of your record of seen events, because the stream delivers each one once it has been processed.

**History shows tool calls. Should I run them all?**
Leave alone any call that already has a result, and any call that your own records say you started. Answer the remaining ones.

**Must I check the session status before sending again?**
Usually not. User events are queued on the server and handled in order, so `client.beta.sessions.events.send()` can be called at any time. Two states are different: a call waiting on you (`stop_reason: requires_action`) and a pause at the session's budget (`budget_reached`). Both accept only settle events, such as `user.custom_tool_result` or `user.tool_confirmation`.

**My first message after reconnecting returned a 400. Why?**
Check whether the session is in one of those two states, where a `user.message` is rejected with a 400. If a call is pending, send its result or confirmation first. Async tools loosen the first case: with them, a session waiting on you usually accepts a `user.message`.